Spread over several time zones, a group of Model Context Protocol (MCP) SDK maintainers has drifted into settling questions on video calls. Aiden, who takes the notes, keeps them in a personal folder and wonders whether that is acceptable.

The calls are fine, but the private folder is not enough. MCP technical governance is facilitated through a shared Discord server for all maintainers, at https://discord.gg/modelcontextprotocol. Each maintainer group is free to choose additional communication channels, which covers the calls. The condition is that all decisions must be recorded and made transparently available on the Discord server, and this includes the supporting discussions as well as the outcomes. After each call, Aiden therefore posts both what the group decided and the discussion behind it to the shared server.